**Our dashboard shows cache writes on each Claude API request, yet cache reads stay below the size of our shared instructions. No errors anywhere. What should I look at?**

Look at how your prompts end. Writes reported in `cache_creation_input_tokens` on every request, with `cache_read_input_tokens` never covering the full shared prefix, is the signature of automatic caching meeting a unique tail. The top-level `cache_control` field places the breakpoint on the last cacheable block. If that comes after per-request content, such as retrieved rows or a one-off question, you keep paying to write bytes that are never read.

Set the breakpoint yourself: add `"cache_control": {"type": "ephemeral"}` to the last content block of the shared part instead of relying on the automatic placement. Then check the `usage` fields again on a second request.